Cloud scheduled tasks are the Claude Code scheduling option that executes in the cloud, Anthropic-managed by default, and not on your own machine. They are the best fit for recurring work that has to happen even when your computer is switched off. A schedule is only one of their triggers: API calls and GitHub events can start them as well. You configure them at claude.ai/code/routines.